State trial court filings come from Trellis, and federal filings come from CourtListener / PACER, in the docket-monitoring template of Anthropic's anthropics/claude-for-legal repository. From those feeds, every active matter gets the same treatment: filings that arrived since the previous check are collected, their types are mapped to candidate deadlines, and the matter's history and open deliverables are cross-referenced. A docket status report and a structured deadline feed come out at the end. The Claude Managed Agent doing this work is `docket-watcher`.